**I'd like to build a VR experience for the web that people open in Quest Browser. What does the Meta VR plugin for Claude offer, and what's it built on?**

The relevant skill is `hz-iwsdk-webxr`, included in the Meta VR plugin in the Claude marketplace. It builds WebXR experiences for Meta VR and Horizon OS using the Immersive Web SDK, abbreviated IWSDK. The plugin's listing names ECS architecture, Three.js integration and spatial UI as the subjects the skill covers. Creating web-based VR/MR apps for Quest Browser is the use the listing gives for it, which is the project you describe.